**Which server does the Windsor.ai for Finance plugin connect to, and what is the connection called?**

The plugin includes a connector called Windsor Finance, and it connects to `mcp.windsor.ai`. Windsor.ai for Finance is the Claude plugin from Windsor.ai for reporting on payments, subscriptions and accounting across Stripe, QuickBooks, PayPal, Xero, Chargebee and Braintree. The two names are easy to mix up: Windsor.ai for Finance is the whole plugin, and Windsor Finance is the connector inside it. Signing in to the Windsor.ai finance MCP server is one of the setup steps handled by the plugin's finance-get-started skill.